`unclassified_call_count` and `distinct_user_count`, reported per connector in Claude Enterprise Analytics API connector usage, miss most connector use in Cowork cloud sessions (those run in Anthropic-managed environments) for dates before December 14, 2026. So does `distinct_connectors_used_count` in user activity, under `cowork_metrics` and `chat_cowork_unified_metrics.sessions`; a user can have connector calls and zero distinct connectors on one day. Those dates are not restated. On December 14 the three numbers can climb with no change in use, while `read_call_count` and `write_call_count` can drop as some calls move to `unclassified_call_count`. Don't compare totals across that date.